An escape-room operator pauses its hint generator for a few minutes every time the in-house token server changes signing keys, because logins to the Claude API tend to fail right afterward. A better ordering of the key change removes the need for the pause.

The generator uses Workload Identity Federation on Claude Platform, trading a signed JWT for a short-lived Anthropic token. When the issuer is registered in `discovery` or `explicit_url` mode, Anthropic caches the published key set (the JWKS), and a brand-new key might be rejected for up to 1 minute while that cache refreshes. To avoid the window:

1. Add the new key to the JWKS.
2. Wait at least 15 minutes before the identity provider signs any token with it.
3. Leave the replaced key in the JWKS until the tokens it signed have expired.